**Python SDK, Claude Messages API. Smallest diff that gets my prompts cached?**

One added line does it. Put `cache_control` at the top level of the request, which turns on automatic caching:

```python
client = anthropic.Anthropic()

response = client.messages.create(
    model="claude-opus-5-6",
    max_tokens=1024,
    cache_control={"type": "ephemeral"},
    system="You review recipes and suggest substitutions.",
    messages=[{"role": "user", "content": "What can replace buttermilk?"}],
)
```

In a raw request body, the same field reads `"cache_control": {"type": "ephemeral"}`. The system then applies the cache breakpoint, the point up to which the prompt is cached, to the last cacheable block. The other route is explicit cache breakpoints, where you attach `cache_control` to at least one individual content block yourself for finer control over what gets cached.